**I set `network_isolated` under `[sandbox]` to keep analysis code in the Claude Science desktop app off the network. Right key?**

It's the wrong one, despite the name. `network_isolated` under `[sandbox]` doesn't control network access from the app's local code-execution sandbox, where analysis code runs on the member's computer. To block that access, put this in config.toml, the per-member settings file you can deploy through an MDM or endpoint tool:

```toml
[sandbox.network]
enabled = false
```

This key belongs to the standalone Claude Science desktop app, which has closed. Access ended on December 16, 2026 (January 8, 2027 for Enterprise), and Claude Science is now in Claude.